Does any of your tools return text that you don't control, or perform an action like a payment or a deploy? A yes to the first means output safety needs attention, and a yes to the second is where it counts most. Settle it ahead of building if you intend to send slow tool results to Claude later on the Messages API, which is the async tools feature of select models such as Claude Fable 5.1. Anthropic's guidance on this is titled "Handle async tool output safely."